Claude 4.5 is where model support begins for searching a tool catalog and loading definitions only when they are needed, and later models support it too. A developer calling a model such as `claude-sonnet-4-6` or `claude-opus-5-6` through the Claude API can choose regex-pattern search or natural language search, since the two have the same model compatibility. These are the Regex and BM25 variants of the tool search tool, with types `tool_search_tool_regex_20251119` and `tool_search_tool_bm25_20251119`.